An invoicing product still extracts line items with Claude Sonnet 4.5 on Amazon Bedrock. The model is marked deprecated, so the engineering manager sets a migration deadline by copying the shutdown date from Anthropic's schedule for the Claude API into the team calendar.

That date may not be the one that applies. Amazon Bedrock is a partner-operated platform, and on such platforms the partner sets a model's lifecycle dates for deprecation and retirement. Those dates can differ from the Claude API schedule.

For the current retirement date of any model on Bedrock, including `anthropic.claude-sonnet-4-5-20250929-v1:0`, the manager should read Amazon Bedrock's model lifecycle page:

```text
https://docs.aws.amazon.com/bedrock/latest/userguide/model-lifecycle.html
```

Anthropic's Model deprecations page remains the place that defines the lifecycle terms Deprecated and Retired. The deadline in the calendar, however, should come from the Bedrock page, since the product's traffic runs there.